**Cutting down revision rounds in Claude Code**

Several rounds of revision cost more effort than one well-specified request. A developer asking Claude Code for a new handler can head off that back-and-forth by including the finish line in the first message: the tests must pass, the code should match the style of the other handlers, and no new dependencies may be added. Conditions like these are acceptance criteria, and the habit of supplying them early is known as saying what "done" looks like.